**Fast mode: tested or listed as not tried**

Fast mode is an optional fourth axis beside model, effort and thinking in a measured Claude API latency search. It is added when the per-task cost limit admits it, when the user asked what it buys, or when it is paired with savings, such as a smaller model, that could keep total cost per task within the limit. Where no such pairing is promising, the options table shows it as "not tried: above your cost limit", along with a price from the Fast Mode documentation.